The settings endpoint at `GET /v1/compliance/organizations/{org_uuid}/settings` is switched on per parent organization, independently of the rest of Anthropic's Compliance API. Setting up the Compliance API therefore does not guarantee that you can read effective organization settings, which are the settings in force for a linked organization. A parent organization that has no access to this endpoint receives 404 Not Found. If every request comes back as 404, contact your Anthropic representative.